The alts-brief skill in Anthropic's Claude for Financial Advisors plugin never initiates a transaction. It reads a client's alternative-investment positions and can flag the cash needed for capital calls (a fund's requests for money the client has committed), but it does not start a subscription, fund a capital call, or place a redemption. Those actions go through the advisor's normal workflow on their alternative-investments platform, for example CAIS or iCapital.